Converting YUV420 to RGB/BGRA before display, managing frame buffers and timing, and writing all of the rendering code are the duties an app takes on when it wants full pixel control over Zoom meeting video on Windows. Without GPU acceleration, CPU usage also runs higher. What the app gains is watermarks, overlays, filters and effects, picture-in-picture, a separate window for each participant, recordings or streams with effects applied, and freedom of layout. The Meeting SDK (Windows) skill in the partner-built Zoom plugin assigns this trade to the self-rendered approach of the Zoom Meeting SDK.